**Q: One run, before 9 seconds, after 7. Good enough to report for a Claude API latency fix?**

Report it if you like, but call it indicative. A single run can't show you the noise, which is the gap between two runs of the unchanged setup on the eval, so a reader can't know whether two seconds is larger than ordinary variation.

Any before-and-after result should state how many tasks and how many runs stand behind it. For example: "9 s before, 7 s after, 30 tasks, one run each, indicative only." Both timings also need to come from the same run, since Claude API latency varies with traffic load and time of day.